**Q: Our whole repo uses TypeScript strict mode, and I want Claude Code to stick to it everywhere. I was about to write a skill for this. Good idea?**

Skip the skill and write the instruction in your project's CLAUDE.md file. CLAUDE.md loads into every Claude Code conversation, so the strict mode requirement is present each time Claude works in the project.

A skill behaves differently. It is a set of instructions that loads on demand, joining the conversation only when Claude matches your request to it. TypeScript strict mode is a project-wide standard that always applies, which is exactly the kind of instruction CLAUDE.md is meant to hold.